A wholesale bakery's developer has just registered an order-forecasting assistant and is looking at the response, deciding what goes into the config file. His first thought is that the identifier alone will do.

With Managed Agents (beta) on Claude Platform, two values from the `POST /v1/agents` response should be stored: `agent.id` and `agent.version`. The ID says which agent a session should run. The version matters because an agent is a versioned configuration, and each update that changes it creates a new immutable version. An ID passed as a bare string resolves to the latest version, while naming a specific one takes both values.

```python
agent = client.beta.agents.create(...)  # setup only
agent_id, agent_version = agent.id, agent.version  # persist both
```

This Python SDK snippet runs once. Later sessions can pass `{type: "agent", id, version}` in their `agent` field, built from the two stored values.